**validate-store command for Docker Compose on an Arm box? And Kubernetes?**

`validate-store` checks the secret manager setup of a self-hosted Claude Managed Agents server, and it has to run where the server runs, with the server's environment. Under Docker Compose, that means inside the server's container. On Arm, the binary directory is `linux_arm64` in place of `linux_amd64`:

```bash
docker compose exec cma-server /opt/cma-server/bin/linux_arm64/cma-server validate-store -config /etc/cma-server/config.yaml
```

For a server installed directly on a host, the command is shorter:

```bash
./cma-server validate-store -config /etc/cma-server/config.yaml
```

On Kubernetes, run that same command as a Job under the server's service account. A passing run ends with a line that says `pass` and exits with code `0`.